An empty shell of the reply is what a client receives first when it streams a Claude Messages API request with web search. The shell identifies the speaker with `"role":"assistant"` and states the `model`, while `content` is `[]` and `stop_reason` and `stop_sequence` both hold `null`. Token counts at that point can be well below the closing ones: for the New York weather question sent to Claude Opus 5.6 in Anthropic's example, 2679 input and 3 output tokens became 10682 and 510 in `message_delta`. The event that delivers the shell is `message_start`.